**End-of-quarter backlog: thousands of support transcripts to summarize with Claude, and results can arrive whenever. What's the cheapest route, and is there a catch?**

Submit them through the Batch API, Anthropic's option for processing large volumes of requests asynchronously. It takes 50 percent off input tokens and 50 percent off output tokens, so both the transcripts you send and the summaries you get back cost half. On Claude Sonnet 4.6, for example, the standard $3 input and $15 output per million tokens become $1.50 and $7.50.

The catch is that fast mode, the premium-priced option for higher output tokens per second, is not available with the Batch API. A request can use one or the other, never both.